**ffplay as a format check for Zoom raw frames**

ffplay is the playback tool that the Zoom plugin's raw video capture guide suggests when frames from the Zoom Windows Meeting SDK look corrupted. The test has two steps: save the raw YUV data, then play it with ffplay. Its purpose is to verify the format, which for this SDK's raw video is YUV420 (I420).